**Q: Users say our Claude-powered assistant feels sluggish. I made an eval with `/claude-api build-eval` so I could speed it up safely. Does the skill have something for speed?**

It does: `/claude-api latency-optimize`. This claude-api skill command is for reducing a Claude app's response time while quality holds, and it is the follow-on when that goal was the reason for building the eval. Your eval's inputs, grader and baseline score give you the quality measurement to hold steady. Spend is handled by a separate command, `/claude-api cost-optimize`, so choose `/claude-api latency-optimize` when response time is the problem.